**Q: I assume the enterprise-search `search` skill only works with a fixed list of six tools. Is that right?**

No. The `search` skill in Anthropic's enterprise-search plugin names six common kinds of source, but any other MCP-connected service is supported too. The six are written as placeholders, each standing for a category of tool: ~~chat, ~~email, ~~cloud storage, ~~project tracker, ~~CRM and ~~knowledge base. Before searching, Claude is told to identify which MCP sources are connected by looking at the available tool list. When none are connected, the skill has Claude point the user to their MCP settings with a message that begins:

```
To search across your tools, you'll need to connect at least one source.
Check your MCP settings to add ~~chat, ~~email, ~~cloud storage, or other tools.
```